The Claude Cookbook notebook "SubQuestionQueryEngine" (March 1, 2024) pairs LlamaIndex's `SubQuestionQueryEngine`, which splits a multi-document query into sub-questions, with Claude Opus 5.5 (`claude-opus-5-5`) in Python. Its logged sub-answers to "Compare the investments made by Uber and Lyft" are grounded in context retrieved from each company's 2021 10-K filing and open with phrases such as "Based on the context provided". One reports that Uber invested approximately $5.0 billion in 2021. Another reports that Lyft purchased $3.8 billion of marketable securities and invested $0.5 billion in term deposits that year.